The release manager at a toy retailer locks the website and payment systems before the holiday rush. This year there is also a shopping assistant whose instructions several teams edit freely, and she asks whether it belongs in the lock.

According to Anthropic's guide to the anatomy of effective commerce agents (September 2026), the agent should be inside the release calendar. It is one deployment unit, so a bad change reaches every user at once. The guide gives three practices:

1. Roll prompt and skill changes to a canary cohort first, a subset of users who get the change before everyone else.
2. Keep a switch that turns off one skill without a deploy.
3. Freeze the agent ahead of peak periods the same way other systems are frozen.

Her holiday lock falls under the third practice.